Enterprises that plan to deploy autonomous AI agents, and want a security framework for doing so, are the subject of a guide that claude.com publishes among its resources. Its listed reading time is 69 minutes, and its approach is to apply Zero Trust to agentic deployments, meaning deployments of AI agents. The title of that guide is "Zero Trust for AI Agents."